**I already have an `AnthropicClient` everywhere. Can I get a future back from one call without swapping client types?**

Yes. `AnthropicClient`, the default client in the Anthropic Java SDK, is synchronous, but calling `async()` on it switches to asynchronous execution. The request then returns a `CompletableFuture` of the message.

```java
import com.anthropic.client.AnthropicClient;
import com.anthropic.client.okhttp.AnthropicOkHttpClient;
import com.anthropic.models.messages.Message;
import com.anthropic.models.messages.MessageCreateParams;
import com.anthropic.models.messages.Model;
import java.util.concurrent.CompletableFuture;

AnthropicClient client = AnthropicOkHttpClient.fromEnv();

MessageCreateParams params = MessageCreateParams.builder()
    .maxTokens(1024L)
    .addUserMessage("Hello, Claude")
    .model(Model.CLAUDE_OPUS_5_6)
    .build();

CompletableFuture<Message> message = client.async().messages().create(params);
```

Without `async()`, `client.messages().create(params)` returns a plain `Message`. You build the parameters the same way for both forms.